**With five Claude Artifacts tools, how does Anthropic suggest matching them to jobs?**

Anthropic's Artifacts page sorts the tools by three uses. For showing your numbers, it lists Claude Slides, Claude Dashboards, and Claude Motion. For pitching and launching an idea, it lists Claude Design, Claude Docs, Claude Slides, and Claude Motion. For keeping a team aligned, it lists Claude Docs, Claude Dashboards, and Claude Slides. Claude Slides is the only tool that appears under all three uses, while Claude Design appears only under pitching and launching. Keep availability in mind when choosing, since Claude Dashboards and Claude Motion are both in beta.